*Our approval queue shows prompts only when a thread reports `requires_action`. With async tools in Claude Managed Agents, prompts show up late. What's going on?*

Your queue assumes that a call needing an answer idles the thread at once. With async tools (Managed Agents beta, header `managed-agents-2026-04-01`) it doesn't. Three kinds of activity keep the thread `running` while a call waits on you: the agent responding, a script computing, or the server running another call.

The thread goes idle with `requires_action` only after all of that has run out and nothing can continue without an answer. At that point, `stop_reason.event_ids` is an array naming every call that waits on you at that moment, so expect several IDs if several calls have piled up.